# Decision guide: which new Claude Code 2.1.335 command fits the task?

Claude Code 2.1.335 (December 3, 2026) introduced or revised the commands below. Start from the need.

**You maintain an agent harness that was written for older models.** Use `/claude-api harness-audit`. It was added to look for dated loop limits, sub-agents, context management, injected reminders and session-start code, and it proposes its fixes as a diff.

**The concern is prompt wording, not harness code.** Use `/claude-api prompt-audit`. The release taught it to flag broad ask-first rules, always-delegate instructions and "treat earlier answers as done" lines. Stop-early guidance that the model needs is kept.

**You want a remote MCP server available as a claude.ai connector.** Run `claude mcp add --web` in the terminal. This option was added for paid plans.

**You want every MCP server turned on or off at once.** Type `all` after `/mcp enable` or `/mcp disable`. With no server name, either command was changed to open the MCP screen in the terminal.

**You need to know which verification programs your claude.ai account belongs to.** Run `/access`. The Cyber Verification Program is one example of such a program.

**You work on a Linux desktop and want the desktop commands.** Both `/desktop` and `claude --desktop` arrived on Linux desktops in this version.